**Q: I paused the commercial-legal interview yesterday. My understanding is that rerunning the command won't make me answer everything again. Correct?**

Correct. When `/commercial-legal:cold-start-interview` runs and finds a paused configuration, the cold-start-interview skill in anthropics/claude-for-legal tells Claude to greet you with this script: "Welcome back. You paused at [section]. Your earlier answers are saved. Pick up where we left off, or start over?" The bracket is filled with the part of the interview where you stopped. Resuming or starting fresh is your call, and the skill instructs Claude not to re-ask questions you have already answered.